**The tool my team uses doesn't show up in Claude's Connectors directory. I take it that means Claude can't connect to it at all?**

Not necessarily. The Connectors directory at https://claude.ai/customize/connectors lists the connectors that Anthropic and other providers offer, but it is not the only route. A service that isn't listed there can still be added to Claude as a connector if you have its server URL.

So the thing to find out is whether you can get a server URL for that tool. If you can, adding a connector that isn't in the directory is the path to take. A connector, in either case, links Claude to an outside app or service so that Claude can find information there and take actions for you.